The Scriptivox Connected apps page lists every app that a user has connected to their Scriptivox account. Scriptivox is a transcription service offered as a plugin in the Claude marketplace. From this page the user can see when a connected app was last used, switch AI access off, or disconnect the app.